**Stopping a local subagent or workflow from your phone**

A subagent or workflow that Claude Code started in the background on your computer can be halted without returning to your desk. Connect to the session from claude.ai/code or the Claude app, and the background subagents and workflows already in progress appear on that device. Stop one there, and the task ends on your computer as well, not just in the remote view. This works through Remote Control, the Claude Code feature that makes web and mobile interfaces a window into a local session.